**Q: What's the best message form for showing a Claude model elapsed time mid-task: system message or user text?**

Prefer a new message, specifically a mid-conversation system message where the model accepts one. That is a system message placed partway through the conversation, here after the newest user message. Confirm that your target model accepts it.

Otherwise, use the in-message form: put the elapsed time at the end of the newest user message. Leave each earlier clock exactly as it was sent, with no updating or deleting, so the cached prompt prefix on the Claude API still matches. For the in-message form in tool loops, note that some models read harness text inside or straight after a tool result as a possible prompt injection.